Standard limits are the figures published for each Claude API usage tier. They state the maximum allowed usage and are not guaranteed minimums. Their intent is to reduce unintentional overspend and to ensure fair distribution of resources among users. An organization whose needs exceed the standard limits of its tier can request higher limits.